Two requests land on the desk of a bicycle manufacturer's only tools developer. Operations wants Claude's supplier reports to follow the company template and brand formatting. A colleague wants generated scripts to follow her personal deployment conventions. So far, both are served by ever-longer prompts.

Agent Skills on the Claude API suit both jobs. A Skill is an organized folder of instructions, scripts and resources. Organizations use Skills to apply brand formatting to documents, to structure notes and reports around company templates, and to run company-specific analytical procedures. Individuals use them for custom document templates, specialized data pipelines, and code generation or deployment conventions.

The developer writes one directory per need, each with a `SKILL.md`, uploads them as custom Skills, and lists them in the Messages API `container` alongside the code execution tool. Even the colleague's personal Skill is accessible to the entire workspace, not scoped to one user.